**Finding the add-in's files on a Windows PC**

Sofia, a desktop support engineer, is tracing where Claude's Office data lives on a Windows laptop used with two Office accounts. She expected one folder per Office app and instead sees two similar folder trees.

On Windows, Claude for M365 data is divided by signed-in Office account. The webview2 folder has one folder for each account. Inside each account's folder she will find two things: an IndexedDB folder named after the add-in's address, and a Local Storage folder. Claude for M365 add-ins are served from `https://pivot.claude.ai`.

The Local Storage folder does not belong to the add-in's address alone. It is a single database for the whole browser profile, shared by every address. That is the main difference from macOS, where local storage sits inside the folder for one address.